**Answering a custom tool call without waiting for idle**

A Managed Agents session in the beta Claude API remains `running` as long as other work is left, which means `session.status_idle` for a given custom tool call may be long delayed or may not come at all. When the call event shows a permission decision, the client therefore responds immediately. It executes the tool and returns `user.custom_tool_result` for `allow`, replies with `user.tool_confirmation` for `ask`, and leaves the tool unrun for `deny`. The decision is the `evaluated_permission` field of `BetaManagedAgentsAgentCustomToolUseEvent`, and this immediate handling applies only when that field is present.